Leaving a live terminal view of a Claude Managed Agents session does not end the session. A developer attached through the `ant` CLI's `ant beta:sessions connect` can step away while the session continues, then connect later and get the whole history reloaded, including whatever happened in between. This action is called detaching, and its keys are Ctrl+C, or Ctrl+D provided nothing is typed in the input.